**Letting analysts use their Google accounts**

A retailer gets its Claude models through Google Cloud, and the cloud lead wants analysts to sign in to Claude Desktop with Google.

For third-party (3P) deployments, Claude Desktop v19.28495.1 (2026-12-15) added Claude Platform on AWS and Claude Models on Google Cloud (Anthropic managed) as inference providers, the services that run the models, in the Admin Console. It also added Google sign-in for Claude Models on Google Cloud (Anthropic managed).

The lead waits until all computers have this version. Then she makes three changes:

1. Set `inferenceCredentialKind` to `interactive`.
2. Enter a desktop-app OAuth client in `inferenceVertexOAuthClientId` and `inferenceVertexOAuthClientSecret`.
3. List the models in `inferenceModels`.